**Q: People call my Claude Opus 4.5 portfolio-site generator's output "AI slop." What does that mean, and must I switch models?**

"AI slop" is what users call the generic look that models can default to when nothing guides their design choices. It isn't a sign that the model lacks ability: Claude Opus 4.5 and Claude Opus 4.6 build complex, real-world web applications with strong frontend design. Try guidance first. Anthropic offers a sample system prompt snippet in `<frontend_aesthetics>` tags that encourages distinctive, creative front ends. It begins like this, then goes on to typography, color, motion and backgrounds:

```text
<frontend_aesthetics>
You tend to converge toward generic, "on distribution" outputs. In frontend design, this
creates what users call the "AI slop" aesthetic. Avoid this: make creative, distinctive
frontends that surprise and delight.
```